A licensed insurance agent spends much of her day working in Claude and wonders whether she can price coverage for a neighborhood bakery without switching to another program. Her office manager, who holds no license, asks whether he could do the same.

MGT Quoting, a plugin listed in the Claude marketplace, answers the agent's question. It lets licensed insurance agents quote MGT small-business commercial insurance without leaving Claude. She adds the plugin to Claude and builds the quote in conversation.

The office manager falls outside its audience, because the listing states: "For licensed insurance professionals only." A second limit applies to the agent's own work. The listing warns that "Quoting output is not insurance advice," so what MGT Quoting produces for the bakery is a quote and should not be treated as advice about insurance.